**Our payroll spend changed and I can't tell why. Does the retiring Intuit QuickBooks plugin for Claude have anything that digs into that?**

The skill for this is `analyze-payroll-cost`, part of the "[Retiring] Intuit QuickBooks" plugin in the Claude marketplace. It analyzes QuickBooks Payroll cost and changes in payroll spend, and it also looks at top-paid employees and pay item drivers. Beyond the analysis, it covers practical ideas for controlling payroll cost. The skill works from connected data such as payroll run, employee, payslip and paycheck data. Keep the retirement in mind, since this connector leaves the directory on Dec 22, 2026 and stops working in January 2027.